**Quick one: what is `transparency_log_leaf_index`, and is it part of the data that gets committed?**

It is an integer giving an event's position in your organization's Access Transparency transparency log (beta). The Compliance API's Activity Feed, `GET /v1/compliance/activities`, includes it on `anthropic_access` and `cmek_preserve` events whenever the event has a leaf, meaning an entry in the log. Other activity types never carry it.

The index is outside the committed data. It is assigned when the event is appended to the log, and it is not one of the fields that make up the leaf. Ignore it when you rebuild a leaf from the served event, and use it as `leaf_index` when you request an inclusion proof.